An enablement lead wants to know which version of the company's Claude usage reports people actually open: the standard one or the one that names colleagues.

Smart Reports are aggregate analyses of an organization's usage over a date range, and their default rendering identifies no member. The Compliance API's feed, `GET /v1/compliance/activities`, logs use of the other rendering as `claude_insights_report_attribution_viewed`. It is recorded in three cases:

- A Smart Report is viewed or downloaded with its usage findings attributed to individual, identified members.
- One session that the report lists is inspected from that attributed rendering.
- An organization admin is shown which members one of the report's recommendations suggests.

```http
GET /v1/compliance/activities?activity_types[]=claude_insights_report_attribution_viewed
```

Because session inspections and recommendation lookups share the type, the number of activities isn't simply the number of times a report was opened.